**How is an ip-clause-review run supposed to end? Does Claude tell me what to do next?**

It ends with options, and the lawyer chooses among them. The ip-clause-review skill in the claude-for-legal ip-legal plugin tells Claude to close with the next-steps decision tree described in the `## Outputs` section of the practice profile, the CLAUDE.md file holding the user's setup. There are five default branches: draft the X, escalate, get more facts, watch and wait, and something else. The skill calls these "a starting point, not a lock-in," and Claude is to customize the options to what the review just produced. As the skill puts it, "The tree is the output; the lawyer picks."